Keeping a team aligned calls for Claude Docs, Claude Dashboards and Claude Slides, in Anthropic's grouping. For pitching and launching an idea, the company names four tools: Claude Design, Claude Docs, Claude Slides and Claude Motion. Showing numbers is matched with Claude Slides, Claude Dashboards and Claude Motion. Dashboards and Motion are marked as beta. These three uses are how Anthropic organizes its page for Claude Artifacts.